"Building always-on agents" is a Claude Platform guide by William Hu, published November 13, 2026. It defines always-on agents as agents that run indefinitely and are both stateful and proactive, meaning they manage context across sessions and take actions without direct supervision. Underneath, the guide says, they use the same core loop as other agents. What sets them apart is the surrounding architecture, built from primitives that control when the agent wakes up, what carries over between runs, and how its work reaches the user.